**Weird: our bill for Claude Opus 4.6 fast mode dropped and responses feel slower. We changed nothing. Any idea?**

Fast mode was removed for Claude Opus 4.6 on June 29, 2026, which explains both symptoms. From then on, requests to `claude-opus-4-6` with `speed: "fast"` stopped getting fast speed and premium pricing. They ran at standard speed and were billed at standard rates. No error was returned, so the change was easy to miss. To confirm what happened on a given call, read `usage.speed` in the response, which reported the speed actually used. If you want fast mode back, the route was to migrate to Claude Opus 4.8.